After rolling out a Claude Code upgrade, IT administrator Beatrice notices that a tool server she had left off her approved list is now loading. She wants to know why, and how to switch it off again.

Claude Code 2.1.305 changed `allowedMcpServers`, the allowlist for MCP servers. It no longer filters stdio servers defined in `managed-mcp.json` that use `${VAR}` only in `env`. A server matching that description, which the allowlist left out, now loads on upgrade.

All the conditions matter: the server is in `managed-mcp.json`, it is a stdio server, and its `${VAR}` references appear only in `env`. To keep such a server off, Beatrice uses `deniedMcpServers`, because omitting it from `allowedMcpServers` no longer has that effect.